`inferenceIdpOidc`, the key that describes an organization's OpenID Connect identity provider in Claude Desktop on third-party (3P) since version 2.7032.0, carries the label "Consent required". When a bootstrap server delivers its value, the value applies only after the user approves it, unless machine-scoped device management set that server's address. The `trustBootstrapDelivery` key overrides this default. No approval is needed for a value set in an MDM profile, the local configuration file, or the Enterprise Admin Console.